**I expected the tags response to hide archived keys and show `null` for keys a project hasn't filled in. That's how it works, right?**

It works the other way on both points. In the `tags` map returned by the Claude Admin API's Get Project Tags endpoint (`GET /v1/organizations/apps/projects/{claude_project_id}/tags`), archived tag keys are included, so a project's value for an archived key still appears. A key for which the project has no value is absent from the map entirely.

When the project has no tags at all, `tags` is an empty object, `{}`. Write your code to check whether a name is present before reading it, and to accept an empty map. The endpoint is in beta for eligible Claude Enterprise organizations.